`anthropic-version` and `x-api-key` are the two request headers listed for the Claude API's List Compliance Group Members endpoint, `GET /v1/compliance/groups/{group_id}/members`. Both take string values. Of the two, `x-api-key` is marked optional, while `anthropic-version` carries no optional marker. A sample curl request to this endpoint sets the version header as `anthropic-version: 2026-10-21`.